An identity engineer named Luis supports staff who use Office in the browser, on desktop and on Mac. He sees three different return addresses tied to Claude's add-ins and suspects two are leftovers.

All three are in use. Anthropic's Microsoft Entra application, Claude for Office, has one redirect URI for each Microsoft sign-in path:

- `https://pivot.claude.ai/auth/callback` (platform: Web) is the admin consent confirmation page, which receives only `admin_consent` and `tenant` from Microsoft. Google sign-in for Vertex AI reuses it.
- `https://pivot.claude.ai/msal-redirect.html` (single-page application) is the Microsoft Authentication Library (MSAL) response bridge for Office on the web, where the host cannot broker tokens natively.
- `brk-multihub://pivot.claude.ai` (single-page application) is the Nested App Authentication broker on Office desktop and Mac.

None of the three receives a Microsoft access token in the URL.